**Argo CD shop here. We're removing a Claude Enterprise MCP tunnel, and leftovers from a failed setup Job won't go away. Fix?**

Start by removing the Job together with its related objects:

```bash
kubectl delete job,sa,role,rolebinding,netpol -n mcp-tunnel \
  --field-selector metadata.name=mcp-tunnel-setup
```

That command applies whenever a failed setup Job or its pods remain on a Helm install, and Argo CD installs follow the same instruction. If the install has another name, use it in place of `mcp-tunnel`.

With Argo CD, an object may still stay afterward. Remove its `argocd.argoproj.io/hook-finalizer` finalizer, for example with `kubectl edit`. Renewal pods that stay on Argo CD are a separate case and are allowed to appear in the final `kubectl -n mcp-tunnel get pods,secrets` check.